`cd /d "%USERPROFILE%"` moves a Windows CMD session to your home folder, which fixes one kind of Claude Code install failure. The CMD install command saves `install.cmd` in the current folder, and you may lack permission to write to places like `C:\Windows\System32` or `C:\`. The symptom is `curl: (23) client returned ERROR on write` or `curl: (23) Failure writing output to destination`, with no `Failed to ...` line after the curl error.

```batch
cd /d "%USERPROFILE%"
```

Run the install command again from there.